**Opening agent view**

Agent view, the Claude Code screen that lists all of a user's sessions, can be opened in two ways. From any session, pressing the left arrow brings it up. The other way is to run this command in the CLI (command-line interface):

```
claude agents
```

Either route leads to the same list of running, waiting, and finished sessions. Anthropic released the feature as a research preview on May 11, 2026.